**Working in an isolated container. Can I make bypass mode reachable from `Shift+Tab` in Claude Code without starting the session in it?**

Yes, launch the CLI with the `--allow-` variant of the flag:

```bash
claude --allow-dangerously-skip-permissions
```

That adds `bypassPermissions` to the `Shift+Tab` cycle without activating it. The mode is absent from the default cycle and appears only after you start with one of these:

* `--permission-mode bypassPermissions`
* `--dangerously-skip-permissions`
* `--allow-dangerously-skip-permissions`
* `permissions.defaultMode: "bypassPermissions"` in user settings, `--settings`, or managed settings

The value doesn't take effect from a project's `.claude/settings.json`. Because `bypassPermissions` runs everything without asking, with a few exceptions, keep it to isolated containers and VMs.